**State and presentation in the email agent demo**

The email agent in the `anthropics/claude-agent-sdk-demos` repository, a Claude Agent SDK demo, has a proposed design called the UI State and Components Specification. It divides the work of showing data in the chat interface between two layers.

The first layer is *UI state*: structured data, such as expenses, packages or tasks, identified by a state ID like `financial_dashboard`. The second layer is *components*: React components that draw that data. Actions and listeners, the email agent's existing units of backend logic, write to the state, and components read it and render it. Under this division, state management is independent of presentation, so a listener that records data needs no knowledge of how the data will look on screen.

Three properties follow from placing the data in its own layer.

**One state, many views.** A component template names the state that it uses through a `stateId` field, and several components can name the same one. A chart, a table and a timeline can all visualize a single piece of state, each in its own way.

**Durability.** UI state lives in the database and is reached through HTTP endpoints. It survives across sessions, so data written during one conversation is still there when the user starts another.

**Live updates.** When state changes, the update is broadcast over WebSocket and reaches every connected client immediately. Components re-render automatically when their state changes.

A package tracker shows the three properties together. A listener writes a new delivery status once. The database keeps that status for later sessions, the WebSocket broadcast carries it to all open clients, and each component bound to that state ID redraws with the new value.